Jonas sized a database column at 500 characters to hold plugin summaries, reasoning that uploads can't exceed that length. One import then failed on a longer value.

In the Claude Enterprise Plugins API, 500 characters is the limit on `description` in an uploaded manifest, and a description the manifest takes from a `SKILL.md` is cut to its first 500 characters. The `description` returned on a plugin version, including the response from Create Plugin Version, can be longer.

The reason is a substitution. If the manifest's description is the first 500 characters of exactly one distinct skill `description` in the version's `components`, the API returns that skill `description` in its place. Jonas widens the column and also allows null, which is returned when the manifest declares no description.